The claim that binary rules stopped extending to child processes in NVIDIA OpenShell 0.1.2 was mistaken, and the openshell-policy project in Anthropic's claude-quickstarts repository, which had made it in an earlier ISSUES.md, later corrected it. The behavior still holds on 0.1.2: a listed ancestor lets an unlisted process use a rule's endpoints. The error came from a test whose curl was never a child of bash, since bash replaced itself with its single command by exec. That test was `bash -c 'curl …'`.